Before sending its first working request, a Model Context Protocol (MCP) client may want to know what it is talking to: the protocol versions that the server accepts, the capabilities it supports and how it identifies itself. In specification version 2026-07-28, one method answers all three questions ahead of any other request. That method is `server/discover`, and its result reports supported versions, capabilities and identity together.